Sofia, an operations lead at a travel agency, is taking an internal gateway out of service and wants Claude to stop calling it right away.

She does this on the **Federated agent access** page of Claude Tag, which needs an organization Owner or an admin with full Claude Tag management permission. In the **Gateways** table she clicks **Remove** in that gateway's row, then confirms with **Remove gateway**. Claude stops using the gateway immediately.

Removal doesn't delete the connection that relied on the gateway. That connection remains in its bundle but no longer works, so a colleague who asks Claude to use it will see Claude report:

```text
request blocked: this credential's audience isn't registered as a gateway for this organization
```

The error continues until the gateway is registered again.